Timing logs for a Claude-powered parts-lookup assistant at an auto repair chain came from two machines: a laptop on office Wi-Fi for the old setup and a cloud server for the new one, each with parallelism turned as high as it would go. The new setup appears slightly faster.

That gap cannot be trusted yet. In a latency-focused eval hill-climb, which compares configurations on a fixed eval, a difference has to clear a set of noise rules. Configurations are interleaved rather than run in separate blocks. The measuring client and path stay fixed throughout. Timed runs use a fixed concurrency, not a maxed-out one. If the remeasured difference cannot be told apart from noise, the team reports it as "can't tell" rather than as a win.